**Allowed Google hosts**, the host list of a Claude Tag Google Cloud connection, accepts a wildcard as the leftmost label. An entry such as `*.storage.googleapis.com` matches any subdomain of `storage.googleapis.com` but not `storage.googleapis.com` itself. The list isn't fixed at connection time: an admin can change it in the **Edit connection** dialog, which opens from the connection's row on the **Claude's connectors** tab.